**`capability_rejected: prompt_too_long` in the Claude apps gateway**

`capability_rejected: prompt_too_long` is the token that the Claude apps gateway sends to the developer in place of Amazon Bedrock's error `Input is too long for requested model.` Claude Code responds to the token by compacting automatically, the same way it responds to `prompt is too long`. The replacement requires gateway v2.1.233 or later, and it applies when the request went to an Amazon Bedrock upstream.